An import won't resolve in a Java app that grades practice essays. The developer assumed that the spend-cap exception sat beside the rate-limit one, but the Claude API Java SDK puts them in different packages.

Classes for HTTP statuses are in `com.anthropic.errors`:

| Status | Class |
| --- | --- |
| 400 | `BadRequestException` |
| 401 | `UnauthorizedException` |
| 403 | `PermissionDeniedException` |
| 404 | `NotFoundException` |
| 409 | `ConflictException` |
| 413 | `ContentTooLargeException` |
| 422 | `UnprocessableEntityException` |
| 429 | `RateLimitException` |
| 504 | `GatewayTimeoutException` |
| 529 | `OverloadedException` |
| Every 5xx | `InternalServerException` |

An error code names one specific cause of an error, and each code has its own class. The spend-cap class is `com.anthropic.models.EnforcedSpendLimitReachedException`. A class also catches its subclasses, so catch this one before `RateLimitException`, and catch the 504 and 529 classes before `InternalServerException`.